**We want our Claude Tag admin work fully automated. Which jobs might still land on a human in claude.ai?**

Plan for two, both handled by an organization owner. The Claude Tag API is in beta for Claude Enterprise organizations, and it can refuse these tasks:

- **Restricted runner pools.** A request whose `settings.environment_id` would put a channel or workspace on a restricted runner pool, or take it off one, returns `400` with `runner_pool_restricted`.
- **Credential deletion.** If your organization can't use the credential endpoints, deleting a credential from a Claude Tag Bundle returns `403` with `claude_tag_credentials_not_enabled`.

In each case, the fix is for an organization owner to make the change in claude.ai. Have your automation catch those two codes and hand the task to an owner.